Edits to earlier turns are better discovered before users hit them. A team leaving Claude Opus 5.5 or Claude Fable 5 for Claude Fable 5.2, with code that constructs `messages` on its own, may be changing past content without realizing it. Claude Fable 5.2 returns a 400 error when thinking blocks come back after such a change. While production traffic is still on the old model, put that code through the prefix check test, using `claude-fable-5-2` as the model.